While tidying up her claude.ai account, a data analyst named Wen spots a plugin source she added last spring and is about to delete it, assuming the three plugins she took from it will stay put.

They won't. In Claude, that source is a plugin marketplace, and removing a marketplace you added also uninstalls every plugin you installed from it. If Wen still relies on any of those three, she should think before removing it. Undoing the step takes two moves: add the marketplace again, then add back the plugins she wants.

She may also find a marketplace she can't delete at all. When a marketplace's menu says **Managed by your administrator**, she has no way to remove it herself.